A machine learning lead must pick a model to power her company's developer tools and wants to know how another vendor made that choice and what it tested.

Qodo, which builds code review and testing products, looked for a model that could match the rigor of human code review while operating at machine speed. It tested multiple models on real-world developer workflows: code generation, test creation, refactoring and issue resolution. According to Anthropic's customer story on Qodo, Claude consistently delivered superior results in those tests, and Qodo chose it. Avishay Bikowsky, Product Manager at Qodo, said of the SWE Bench benchmark, "we tested multiple models and Claude consistently outperformed." The story adds that user feedback agreed with the benchmarks, with teams finding Claude's responses more thoughtful, reliable and aligned with how they build software.